**How an agent loop learns that Claude is idle until a result comes**

During a slow job that was answered with `status: "running"`, `claude-opus-5-6` may have nothing else to do or say. It signals this on the Claude Messages API through a normal tool call. The response stops with a `stop_reason` of `tool_use`, and the loop tells the call apart by its name:

```json
{ "type": "tool_use", "id": "toolu_02", "name": "wait", "input": { "timeout_seconds": 120 } }
```

A `name` of `wait` identifies the wait tool of async tools, which the application declared in `tools` and is responsible for answering.